A travel-research agent built on the Claude API works through long sessions and relies on context editing to manage its context. The developer has also turned on pausing and continuing, and notices that a continuation shows the same edits as before, with nothing new.

This is how context editing combines with Resumable Messages (beta, header `resumption-2026-10-08`). A request that carries an `available` resumption token, the token that continues a paused turn, repeats the edits made earlier. Fresh edits happen in such a request only after a server tool result.

For the agent, a continuation with no server tool result brings no additional edits, so monitoring shouldn't treat the repetition as a fault. A continuation in which a server tool returns a result can go on to make new edits after that point.